An integration developer needs one of his Claude agents on Amazon Bedrock to send an extra beta header value, and he worries that the edit will rebuild the agent.

The `anthropic_beta_bedrock_agent` resource in the Anthropic Terraform provider has an optional `betas` argument, a list of strings sent in the `anthropic-beta` header. These values are added to `managed-agents-2026-04-01`, which is always sent, and to the `betas` set on the provider itself. Changing only this list updates the resource in place, so the agent is not replaced.

If the API later stops accepting one of the values, he corrects the list and runs:

```shell
terraform apply -refresh=false
```